**From a developer maintaining a live app**

*A colleague says "beta" on Claude Platform OAuth is a marketing label and we can wire it in and forget it. True?*

No. Claude Platform OAuth is a Beta Service, meaning prerelease software, and the label has practical consequences. Its endpoints, its parameters and its behavior can all change during the beta, so an integration that works today may need updates. It also might not be suitable for production use, which matters for an app that already has users.

The label has a contractual side too. The service is provided under the Service Specific Terms (https://www.anthropic.com/legal/service-specific-terms) together with your agreement with Anthropic, such as the Commercial Terms of Service (https://www.anthropic.com/legal/commercial-terms).